**Comparing what a memory said at two points in its history**

To compare two past states of a memory in a Claude Managed Agents (beta) memory store, a developer needs the whole text of each snapshot. Listing the store's memory versions identifies the two snapshots; fetching each one individually by its `memver_...` ID supplies the full `content` on top of the list fields. That individual fetch is `GET /v1/memory_stores/{memory_store_id}/memory_versions/{version_id}`, known as GetMemoryVersion and sent with the `agent-memory-2026-07-22` beta header. A snapshot that was redacted has no text left to compare.